A consultant juggling several client repositories started an unattended Claude Code job in one of them, using a reviewer agent scoped to that project:

```bash
claude --agent code-reviewer --bg "address review comments on PR 1234"
```

Days later he resumes it from a different directory and wonders whether it still runs as the reviewer with limited tools.

When a background session (part of agent view, in research preview) launched with `--agent` resumes or restarts, Claude Code restores the agent and its tool restrictions. It searches the session's own directory for the agent first, provided he has trusted that workspace, so a project-scoped agent still loads when the session is resumed from elsewhere.

Deleting the agent changes the outcome. If the agent no longer exists, the session continues with the default tools, and its transcript opens with a warning naming the agent.